After two days at a trade show, a freelance event planner returns to long threads in the RingCentral Team Chat workspace she shares with a client. She also has routine chat chores piling up. She works alone and wonders whether a tool for this is meant only for large departments.

The RingCentral Chat plugin for Claude is intended for both individuals and teams. Its listing in the Claude marketplace names three aims for the people it is designed for: using AI to automate administrative chat tasks, catching up on fast-moving discussions, and collaborating efficiently inside RingCentral Team Chat. Her backlog of threads matches the second aim, and her routine chores match the first. A solo user like her fits the stated audience as much as a group does. The plugin connects Claude to RingCentral Team Chat and is currently in Beta.